**Claude for Intune: enabling Microsoft sign-in for email domains**

Claude for Intune, the managed Claude iOS app for Enterprise plan organizations on Microsoft Intune, depends on a step that Anthropic performs. Employees cannot sign in until Anthropic has enabled Microsoft sign-in for the organization's email domains. To request this, an admin contacts the Anthropic account team or support and lists the email domains that employees use to sign in.